An on-call alerting service written in Go should attach a Claude-written explanation to each incident. The service runs under an AWS role, and its author is hunting for a separate AWS module to add to the project.

For Claude Platform on AWS, the Anthropic-operated way to reach Claude with AWS authentication and billing, the Go client sits under the `aws` path of the Anthropic Go SDK's v2 module. Installation fetches that module:

```bash
go get github.com/anthropics/anthropic-sdk-go/v2
```

The package is imported under the alias `anthropicaws`:

```go
import anthropicaws "github.com/anthropics/anthropic-sdk-go/v2/aws"
```

The client is built by passing a context and a configuration struct:

```go
anthropicaws.NewClient(ctx, anthropicaws.ClientConfig{})
```

With an empty `ClientConfig`, the region and the Claude workspace ID need to be in the environment as `AWS_REGION` and `ANTHROPIC_AWS_WORKSPACE_ID`. Requests from the alerting service then name bare model IDs such as `claude-sonnet-5-6`.